**Input token counts run higher than the log you sent**

Nadia runs a CI assistant that returns long build logs to Claude minutes after a build starts. Her cost dashboard shows slightly more input tokens than the logs alone explain, and the gap grows with longer logs.

She uses async tools on the Claude API. Her application answers a slow tool call at once with a running result (`status: "running"`) and later sends a late result, which is a further `tool_result` for the same call. The API adds short text of its own to both kinds of result, and that text counts toward input tokens. In a late result, the addition includes one or two tokens per line of output, so a 1,000-line log gains 1,000 to 2,000 tokens from that part.

Her code needs no change to support this text: the application neither writes it nor parses it. She only has to include it in her token estimates.